Four credential types can be added to a Claude Tag Bundle through the Claude Tag API, which is in beta for Claude Enterprise organizations only. Each matches one kind of secret that Claude Tag uses when Claude calls an outside service from Slack.

| Type | Secret |
| --- | --- |
| `bearer` | API key or token sent in an HTTP header |
| `basic` | Username and password |
| `gcp_service_account_key` | Key file of a Google Cloud service account |
| `oauth2_jwt_bearer` | Private key for the OAuth 2.0 JSON Web Token (JWT) bearer flow |